A travel-itinerary builder falls back from Claude Fable 5.2 to Claude Opus 5.6 when its monthly budget runs low. The developer changes only the model name and believes that every other setting stays equal, because the code never says how hard the model should work.

Leaving it unsaid means each model applies its own default for the effort parameter, which steers how much the model thinks. On the Claude API those defaults differ:

| Model | Default effort |
| :-- | :-- |
| Claude Fable 5.2 | `high` |
| Claude Mythos 5.2 (verified organizations only) | `high` |
| Claude Opus 5.6 | `medium` |
| Claude Sonnet 5.6 | `medium` |
| Claude Haiku 5.5 | `medium` |

The fallback silently moves from `high` to `medium`. Setting effort explicitly removes that hidden change. Before adding another model to the chain, check its entry: a model with no default effort value does not support the parameter.